**Finding the marketplace name for a plugin install**

If you need the name of a plugin marketplace for a Claude Code GitHub Action workflow, look in that marketplace's manifest. The repository URL is not what determines the name. Once you have it, write the plugin name, an `@`, and the marketplace name, giving `plugin-name@marketplace-name`. The input that takes this string is `plugins`, used alongside `plugin_marketplaces`.

```yaml
with:
  plugin_marketplaces: "https://github.com/anthropics/claude-plugins-official.git"
  plugins: "code-review@claude-plugins-official"
```